**New proxy is listening. How do I start the second tunnel client and know it connected?**

*I'm partway through a no-gap change to a Claude Enterprise MCP tunnel on Docker Compose. The second project's name is in `NEW`, and its proxy logged `mcp-proxy listening`.*

From the same shell and deployment directory, bring up the new project and read the tunnel client's log:

```bash
docker compose -p "${NEW:?}" up -d && sleep 5 && docker compose -p "$NEW" logs tunnel-client
```

Two things must be true of the output before you move on to testing. It must show `relay authenticated`, and it must contain no `at capacity` line. Seeing `relay authenticated` alone isn't sufficient if an `at capacity` line also appears. When either check fails, remove the new project with `docker compose -p "${NEW:?}" down` before another attempt.